A support lead named Tomás has Claude write a one-sentence diagnosis for each customer ticket. He checks some of these himself, a script checks the ticket IDs, and a colleague suggests having another model review the sentences. He isn't sure how these checks relate to one another.

All three are graders. In an eval, which is a test that models take, Claude Academy's Introduction to Evals course uses "grader" for anything that grades an answer, whether that is code, a model, or a person. His colleague's idea has a more specific name: an LLM judge, meaning a second model that checks an answer and decides whether it is right. Tomás's script is therefore a code grader, he is a human grader, and the reviewing model would be an LLM judge. Before relying on that judge, he should grade a sample by hand.